# Measuring value, testing agents and planning for failure

An organization that adopts Claude can ask what value it has gained, how an agent performs with a new model, and what might go wrong once an agent has access. Three items published by Anthropic each bear on one of these questions.

The first concerns value. An IDC study looked at four enterprises that use Claude Code across the software development life cycle (SDLC) and at the value those enterprises have realized. Anthropic sponsored the study and shares its findings under the title "Understanding the business value of Claude Code."

The second concerns repeated testing. Cresta built Conductor on the Claude Agent SDK. Conductor is an agent whose job is to build other agents, and Cresta's team puts it through evaluation with each new Claude model.

The third concerns risk. Anthropic's account of how it secures its own agents names overreach, hijacking and misuse as the three things to plan for when an agent receives real access. Anthropic holds that human approval alone won't catch all of them, so it begins from what it calls a harder assumption: "any single layer can fail."

Each item looks at a different moment. The IDC study covers value already realized, Cresta's evaluation recurs with every new model, and Anthropic's security assumption is the starting point of its planning.